Staying under the fast mode rate limit does not guarantee that a `speed: "fast"` request to the Claude API will go through. If fast mode usage climbs sharply, the request can be refused with a `429` error because of ramp limits that fast mode has of its own. The other route to the same status code is going over the dedicated fast mode rate limit. In that case the client learns when capacity is available by reading the `retry-after` header. Fast mode is the premium-priced setting for higher output tokens per second on models like Claude Opus 5.5.